When the Artifact tool is off in Claude Code v2.1.242 or later and a managed policy seems unable to restore it, look for a `false` somewhere else. The value may sit in a lower-ranked admin source, such as a `managed-settings.json` file beneath an MDM policy, or in a developer's project, user or local settings. Any one of them disables the tool, and a higher-ranked source cannot override that. The key to search for is `enableArtifact`.